**Q: Since tools are editable on an idle session, I figured the system prompt would be as well. How do I rewrite it between turns?**

You can't rewrite it. The agent's configured `system` field (`System` in the C# and Go SDKs, `system_` in Ruby) stays fixed for the whole lifetime of a Claude Managed Agents (beta) session, and being `idle` makes no difference to that.

Adding to it is another matter. Sending a `system.message` event appends system-level guidance while the session is under way, but only on models that support that event. The configured `system` value itself remains unchanged. If the session needs a different prompt from the agent's altogether, set `system` through agent configuration overrides when creating the session.